**Q: What's the `Gateway sign-in` line in Claude Code's `/status`? Mine reads `not signed in`.**

Run `/login`. That is the fix whenever this line reads `not signed in`.

The `Gateway sign-in` line shows up on the **Status** tab when your organization has developers sign in with a company account to reach its LLM gateway, which is the proxy it runs between Claude Code and the model provider. After signing in, close any open menu and send Claude a prompt. A normal answer that comes back without an error confirms the connection to the gateway.